Claude Sonnet 5.5 as a starting point brings four notable Messages API changes on the way to Claude Opus 5.6. Remove the `between_tools` thinking type. Replace any Sonnet model that you name as an advisor or a fallback. Set the effort level explicitly. On Amazon Bedrock, replace the `computer_20251124` tool with the computer use toolset. Code written for Claude Sonnet 5.6 shares the second change, so its Sonnet advisor and fallback names have to be replaced as well.